**Two setup mistakes behind refused Claude Tag AWS requests**

An IAM OIDC identity provider whose URL isn't exactly `https://identity.anthropic.com/agents`, for instance one missing the `/agents` path, is the usual cause when Claude Tag's sign-in to an AWS role is logged in CloudTrail with an invalid-token or provider error. A different problem leaves CloudTrail empty, because Claude didn't sign in at all. The things to check then are whether an allowed domain is taking priority and whether the requested host is missing from the role connection's **Allowed hosts**.